**`thread_fingerprint_mismatch`: check whether `fallbacks` appeared or vanished**

`thread_fingerprint_mismatch` is an error code that a continue request on a Claude API message thread (beta header `message-threads-2026-08-12`) can return with HTTP status 400. A continue request sends only the new messages of a stored conversation. Two mistakes with the server-side fallback parameter produce this code: including `fallbacks` when the create request had none, and omitting `fallbacks` when the create request included it. Compare the failing request with the one that created the thread. Changing only the value of `fallbacks` is allowed.